**Am I right that Claude Cowork can't see anything on my disk until I give it a folder?**

Yes. Claude Cowork sees no files until you explicitly connect a folder. You don't have to do this during initial setup, where granting folder access is an optional step. The first time you ask Claude Cowork to work with files, it prompts you to connect a folder. That first choice isn't final either, since you can connect more folders later.